A support lead at a small software company keeps switching between her AI assistant and a separate tool whenever an outage hits, and she wants the assistant to see the same incident and on-call information she does. Her team already tracks incidents in Rootly. The answer is the Rootly connector, listed in the Claude marketplace at claude.com/marketplace/plugins/rootly-connector. Its listing describes it as a way to "Connect AI agents to Rootly for incident management, on-call, and reliability data." The page has an Add to Claude button, which opens in a new tab. Behind the connector is the Rootly MCP server, which gives MCP clients such as Claude access to the Rootly incident management platform.